Four weeks is all that a hospital group's operations manager has to show her board whether a new AI tool deserves further effort. What belongs in those weeks? Anthropic's guide "Deploying Claude across your organization" calls Month 1 of a Claude Cowork rollout the Evaluate phase and lists four actions: run a security review, identify 2-3 champion teams of early adopters, install pre-built plugins, and connect 1-2 core systems. The target is for champions to reach Level 1, the stage at which they are familiarizing themselves with the tool. According to the guide, she should expect to see champions reporting back use cases and the first "this saved me an hour" moments. Measurable time savings are listed for the next phase, Months 2-3.